**Google Cloud, Anthropic managed: files in Messages only, or agents too?**

*Terse answer is fine. Also, any model limits?*

Both APIs work. On Claude Models on Google Cloud (Anthropic managed), files stored with the Files API can be used in the Messages API and in Managed Agents, and each is Available on all models.

In a Messages request, the uploaded file's `file_id` goes in a `document`, `image` or `container_upload` block, provided the model supports that file type. In Managed Agents, you either mount the file into the session's sandbox or place its `file_id` in an `image` or `document` block of a `user.message` event. This matches what the Claude API and Claude Platform on AWS offer for the Files API.